State is kept in agent sessions, and transcripts stay stored until a developer removes them by deleting them. That is the data handling behavior of Claude Managed Agents (beta), which in general falls outside zero data retention, abbreviated ZDR. A single arrangement is excepted from the ineligibility, and it combines two conditions: the Managed Agents setup is self-hosted, and it is under Legacy ZDR.